Six essential principles govern the manifesto that Claude drafts ahead of a generative artwork. Listed in order, they are algorithmic philosophy, process over product, parametric expression, artistic freedom, pure generative art and expert craftsmanship. The manifesto is called an algorithmic philosophy, and it describes an aesthetic that a p5.js sketch then carries out. This list of six appears in the `SKILL.md` file of algorithmic-art, a skill in the GitHub repository anthropics/skills published by Anthropic.